# Troubleshooting a session browser built on the Claude Agent SDK (Python)

These entries cover the session management functions in `claude-agent-sdk` v0.1.51 and later, which read conversation transcripts from disk.

**Dates in the sidebar are wrong.** `last_modified` on an `SDKSessionInfo`, the per-session object from `list_sessions()`, counts milliseconds. Convert it with `datetime.fromtimestamp(s.last_modified / 1000)`.

**Branch, tag or title cells have no value.** `git_branch`, `tag` and `custom_title` can all be empty. Write `s.git_branch or "-"` and `s.tag or "-"`, and fall back from `s.custom_title` to `s.summary`.

**The code can't find a message's text.** A `SessionMessage` from `get_session_messages()` has three parts: `type` ("user" or "assistant"), `uuid`, and `message`. The last is a dict shaped like the Anthropic Messages API, with `role` and `content`. Collect the text blocks from the content list:

```python
text_parts = [
    b.get("text", "")
    for b in m.message.get("content", [])
    if isinstance(b, dict) and b.get("type") == "text"
]
text = " ".join(text_parts).strip()
```

**Some chat bubbles are blank.** The extraction above produces an empty string for some messages, so check `text` before drawing a bubble.

**The chat opens at the beginning instead of the latest turns.** `get_session_messages()` applies `offset` oldest first, which makes page 0 the start of the conversation. To open on the last 50 messages, set `limit` to 50, use an offset near the end, and load earlier windows as the user scrolls up.

**A soft-deleted session still appears.** Tagging a session `"__hidden"` with `tag_session()` keeps the transcript file so that the data stays recoverable. Your list view has to do the hiding:

```python
for s in list_sessions(directory=DEMO_DIR):
    if s.tag == "__hidden":
        continue
```